**Q: Honestly, I just want to write my tools and not build an OAuth server. I don't much care where the thing is hosted. Is there a shortcut?**

There may be. According to the auth reference in Anthropic's `build-mcp-server` skill, several MCP-focused hosting providers have built-in support for DCR (Dynamic Client Registration) and CIMD (Client ID Metadata Document), the two OAuth 2.0 methods it covers. With those providers you implement the tool logic and they run the authorization server. The reference calls this usually the fastest path to a working OAuth-protected server when the user has no strong hosting preferences, which fits your case. It also says to check each provider's docs for current capabilities.